Coaches on a swimming training platform upload stroke clips alongside photos and written notes. Search currently depends on someone typing tags for every clip, and the backlog of untagged footage keeps growing.

A multimodal embedding model, which turns more than text into vectors, addresses the footage directly. Anthropic does not provide embedding models, so the developer turns to an outside provider. Voyage AI by MongoDB offers `voyage-multimodal-3.5`, which can vectorize interleaved text, images, and videos. It is described as the first production-grade video embedding model, and a lesson that mixes notes, stills, and clips is the kind of interleaved content it takes.

In the `voyageai` Python package, the developer calls it with `multimodal_embed()` instead of the `embed()` method used for text models. Its context length is 32,000 tokens. Embeddings have 1024 dimensions by default, and 256, 512, or 2048 can be chosen.